**Q: What's the least-effort way to turn on prompt caching with the Claude API? I'd rather not work out where markers go in my messages.**

Use automatic caching. Add a single top-level `cache_control` to your request, and the cache breakpoint is placed for you. The breakpoint is the marker for how much of the prompt to cache. It ends the prefix, the repeating start of the prompt made of tools, system prompt and prior messages. Later calls then avoid reprocessing that content.

On a follow-up turn, `usage.cache_read_input_tokens` shows whether the cache was read. If you later want control over placement, explicit cache breakpoints let you set up to four yourself, which suits prompts whose parts change at different rates.